# Design note: routing support tickets with the Claude API

This note sketches a service in which Claude assigns incoming support tickets to teams. The API and prompting facts reflect the Claude documentation used in the Claude Cookbook guide "Retrieval augmented generation", published July 2, 2024.

**Prompt.** Written routing rules can be misread, and including examples in the prompt lowers the chance that Claude misinterprets them. The example set will deliberately include edge cases, such as tickets whose request is implicit, because examples of edge cases can improve Claude's routing performance.

**Screenshots.** Customers sometimes attach images. Each one is base64-encoded and placed in an image content block inside the message content. Supported formats are JPEG, PNG, GIF and WebP, so the intake step checks attachments against that list.

**Lookups.** Some tickets call for an order lookup, which the service offers to Claude as a tool. Claude decides when the tool is needed and then produces a tool use request. The signal is a response whose `stop_reason` is `tool_use`. Our service pulls out the tool input, runs the lookup client-side in its own code, and returns the results to Claude.

**Overload.** High usage can surface in two forms. A streamed response, delivered as a series of events, may contain an `overloaded_error` event. In a non-streaming context the corresponding error is HTTP 529. The service treats both as the same condition and keeps the affected ticket marked as unrouted, so that it is not lost.